Unsure which container needs the connection secret, a developer at a pottery studio pasted it into every service that links the class-booking MCP server to Claude.

Only one of them reads it. In the Docker Compose deployment of MCP tunnels on Claude Platform (research preview), `cloudflared` is the single long-running container that receives `TUNNEL_TOKEN`, and it arrives as an environment variable. The `mcp-proxy` service doesn't list it.

The value comes from the host shell, so export it before starting. Its origin depends on how the tunnel was installed:

```bash
# Programmatic access: the setup component wrote it to data/
export TUNNEL_TOKEN=$(sudo cat data/tunnel-token)

# Manual flow: the value copied from the Claude Console
export TUNNEL_TOKEN='eyJ...'

docker compose up -d
```

Run only the export line that matches your flow. The compose file has no default for the variable, so each fresh shell and each reboot needs the export again.